**Design note: what a transparency log verifier stores**

*Scope.* This note covers storage for a client that verifies the Access Transparency transparency log (beta) through the Compliance API endpoints under `https://api.anthropic.com/v1/compliance/transparency_log/`.

*No shared cache.* The client calls the endpoints with no shared cache between it and the API. Every response is marked `private` in `Cache-Control` and carries `Vary: x-api-key`, so caching is limited to the requesting client.

*Client cache policy.* The client follows the header on each response:

| Response | `Cache-Control` | Action |
| --- | --- | --- |
| Full tile of Merkle hashes | `private, max-age=604800, immutable` | Cache |
| Full entry bundle of leaf bytes | `private, max-age=604800, immutable` | Cache |
| Checkpoint, proof, keys, partial tile, error | `private, no-store` | Do not cache |

Full tiles and full bundles qualify because they never change. Partial tiles fall in the `no-store` group even though they are tiles.

*Latest checkpoint.* A checkpoint is the signed statement of the log's tree size and root hash. Each run fetches it anew. Reusing an old one as the current state would understate the size of the log, and freshly served Access Transparency events would appear to have no coverage.

*Saved checkpoint.* The ban on caching is separate from durably keeping the last verified checkpoint. That record is the starting point for a consistency proof to the latest checkpoint, and it never stands in for the latest one.

*Key rotation.* The saved checkpoint may carry the signature of a key that has since been replaced. Rotation works as a cutover, with the new key taking over signing from some checkpoint onward. When the rotation is planned, `GET /v1/compliance/transparency_log/keys` shows the new key in `log_keys` before it signs and continues to list earlier keys, so the saved checkpoint keeps verifying.